Mike Krieger's Python-to-TypeScript migration at Anthropic went beyond a fixed list of seven test scenarios. Claude designed its own end-to-end test suite and ran it autonomously overnight, fixing what broke and re-running four nights in a row. Anthropic reports that this caught the "paper cuts" no scenario list would have predicted. Anthropic's July 2026 account names Claude Fable 5 and Claude Opus 4.8 as models used in its migrations but does not say which model built this suite.